A developer who wants a supported Claude model to produce its output more quickly, without giving up any intelligence or capability, can pay a premium for a faster inference configuration of that same model. The gain reaches as much as 2.5 times the output tokens per second of standard speed. On Claude Platform, this trade of higher price for higher output rate is called fast mode.